Server-side fallback, client-side fallback, and your own retry are the three ways to send a refused Claude API request (one declined by a safety classifier) to another model. The server-side option has the API retry inside one request. The client-side option fits SDK users who want one setting on the client. A self-written retry covers custom logic. The first two are in beta.